Rehearsing a demo for a car wash chain, a developer wants to show the release note arriving while a deploy is still under way. The fake deploy sleeps for 2 seconds, and its outcome keeps showing up ahead of the note.

That is expected with async tools in Claude Managed Agents (beta, header `managed-agents-2026-04-01`), where a custom tool runs in the background while the client sends more messages. The wording and order of the agent's messages differ from run to run, and a fast tool can finish before the agent answers the follow-up. A slower Python stand-in gives the draft time to arrive first:

```python
def run_deploy(tool_input: dict[str, object]) -> str:
    time.sleep(60)
    if "branch" not in tool_input:
        raise ValueError("branch is required")
    return "Deployed to staging."
```

After changing the sleep from 2 seconds to 60, run the program again with a new session.